Get Skill Version, the endpoint that retrieves one version of a skill, can be called on four platforms. The Claude API uses `api.anthropic.com` with a bearer API key. Claude Platform on AWS uses `aws-external-anthropic.$AWS_REGION.api.aws` with SigV4 signing. Google Cloud (Anthropic managed) uses `claude.googleapis.com` with a gcloud access token. Microsoft Foundry uses `$ANTHROPIC_FOUNDRY_RESOURCE.services.ai.azure.com` with an `api-key` header. All four URLs end in `/v1/skills/{skill_id}/versions/{version}`.